**I use Claude Pro today. If my company moves me to the Claude Team plan, I should get more usage even on the cheaper seat, right?**

Yes. According to Anthropic's January 28, 2026 announcement about the Claude Team plan, every Team seat includes more usage than the Pro plan. That covers both seat types: the lower-priced standard seat and the higher-priced premium seat. Between those two, a premium seat includes five times the usage of a standard seat. Note what that multiple compares: the five-times figure measures Team premium seats against Team standard seats, while the comparison with Claude Pro is stated simply as more usage.